Verbosity bias and label deference are both limited through the prompt of an LLM judge, the model that grades outputs in a Claude Platform eval. Against verbosity bias, the prompt instructs the judge not to reward length for its own sake; judges reliably prefer longer answers otherwise. Against label deference, the prompt never reveals which response is the "reference", the "baseline" or the "human" one.